**Server paths in `claude_desktop_config.json`**

The path to a Model Context Protocol (MCP) server in Claude for Desktop's `claude_desktop_config.json` must be absolute. Running `pwd` on macOS or Linux, or `cd` in Windows Command Prompt, prints it. Windows paths need care inside JSON: write them with double backslashes (`\\`) or with forward slashes (`/`). For a Python weather server launched by `uv`, the Windows arguments look like this:

```json
"args": [
  "--directory",
  "C:\\ABSOLUTE\\PATH\\TO\\PARENT\\FOLDER\\weather",
  "run",
  "weather.py"
]
```